Prompts from the sales team reach a retailer's approval service, but those from a nightly script that calls Claude with an API key never do. The data engineer who owns the script assumes that the network is misconfigured.

One field in the Compliance API may explain it. GET `/v1/compliance/organizations/{organization_id}/settings` returns the settings in force, including `inference_hooks_configuration`, which describes how Inference hooks ask the organization's endpoint for verdicts on prompts. Its boolean `rbac_inclusion_enabled` says whether only members of selected custom roles are inspected. While it is true, requests not tied to a member, such as those made with an API key, are not inspected. A value of true would account for the missing script traffic.

Roles excluded from inspection are not reflected in this setting. It is returned only while `inference_hooks_enabled` is true and an endpoint has been saved, and its absence means that no prompt is inspected.